Sessions, commits, pull requests, and lines of code are the four daily per-user Claude Code measures that an organization can get from either Anthropic product analytics API. The lists diverge after that. Tool acceptance and estimated cost by model come with the API for Claude Platform organizations, the Claude Code Analytics API. Tool actions appear in the user activity data for Claude Enterprise organizations, which is part of the Claude Enterprise Analytics API.